Marco leads a mobile team and wants Claude to open pull requests from the team's Slack channel. He has generated a GitHub token and is looking through the credential choices for the one that would accept it.

None of them is the right route. In Claude Tag, GitHub repositories are connected through the Claude GitHub App, not through a custom connector's **Credential type** such as **Bearer** or **Basic**. Custom connectors exist for services with an API that the **Add a connector** list doesn't show, but GitHub repository access is configured through the app.

The Claude GitHub App is what gives Claude branches, pull requests, review, and CI follow-up on GitHub, and read and write is the recommended access for code. Marco can set the token aside and ask an admin to configure GitHub access with the app.